An open network that still can't get Claude Code through first-run setup may mean the product isn't available in your country, and https://www.anthropic.com/supported-countries lists where it is. Before concluding that, test the API host with `curl -I https://api.anthropic.com` and make sure the firewall allows the hosts Claude Code requires. If a proxy variable appears in the error text, verify where it points and have the network team permit HTTPS through that proxy to the listed host. These steps address the message `Unable to connect to Anthropic services`.